`--auth` carries the whole `auth` object on the command line when the `ant` CLI creates a `wag` credential, the vault entry for workload authorization grants in Claude Managed Agents (a request-only Claude API beta). Use it instead of standard input, where some `ant` releases silently drop `scope`, the OAuth scopes to request. Substitute your own vault ID, server URL and scopes:

```bash
ant beta:vaults:credentials create \
  --vault-id vlt_011CZkZDLs7fYzm1hXNPeRjv \
  --display-name Tickets \
  --auth '{type: wag, mcp_server_url: "https://mcp.example.com/mcp", scope: "tickets:read"}'
```